**Q: Is it true that Anthropic's clinical trial protocol skill wants a pregnancy reported even when it's a male participant's partner who is pregnant?**

Yes. Subsection 8.3.9 covers pregnancies in female participants and in partners of male participants, and both are reported to the sponsor within 24 hours of awareness. The pregnancy report form gives the estimated date of conception, the estimated due date and the pregnancy test result.

For detection, women of childbearing potential (WOCBP) have a serum β-hCG test at screening and urine pregnancy tests at later visits, per the Schedule of Activities. Once pregnancy is confirmed, the study intervention is discontinued immediately and no further doses are administered.